Toggling Allow network egress off for Claude's code execution and file creation does not close every network path. One set of connections can still communicate over the network, and can still transfer files with connectors, no matter how egress is configured. Those connections are MCP (Model Context Protocol) integrations, and an organization that has them enabled in Claude should assess their configuration as a separate matter.